The maintainer of an open-source code-review bot receives a pull request titled "cut API spend". It adds Claude API prompt caching to the bot's static prompt, and the description claims that caching now works. He has no usage history to consult and no way to confirm the claim by reading the diff.

The contributor should ship a cache probe alongside the caching change. This scratch script, written for the bot's own stack, sends one representative request twice with identical bytes, prints `input_tokens`, `cache_creation_input_tokens`, `cache_read_input_tokens` and `output_tokens` for both, and exits non-zero if the second request's `cache_read_input_tokens` is zero. With it in hand, the maintainer runs the before/after comparison himself: once without the change, once with it. He should expect the runs to spend real tokens, and he should use a scratch environment if the request's tools mutate state.